Camera and microphone access on Android depends on permissions that can be denied, and an app joining a Zoom Video SDK session is advised to deal with the permissions, and with a denial, explicitly. The Kotlin join example that starts video and audio after a successful join contains no permission code of its own; the point appears in the notes below it. This guidance belongs to the Android Session Join Pattern in the Zoom plugin, a partner-built Claude plugin in the anthropics/knowledge-work-plugins repository.